**Primary and child threads in a Managed Agents session**

Work in a Managed Agents session (Claude API, beta) executes in threads. There is one primary thread per session, and there may be no child threads or several. To find which thread spawned a given thread, read the parent reference on its thread object. That reference holds the spawning thread's ID, and it is null on the primary thread. The field that carries it is `parent_thread_id`.